If a fresh conversation shows none of the notes that Claude saved earlier, two settings in the application deserve a check. One is whether the handler that executes Claude's file requests is serving the store where those notes were written. The other is whether the request carries the identical `tools` entry.

```json
{"type": "memory_20250818", "name": "memory"}
```

Both must match the earlier conversation for the Claude API memory tool to continue from the same memory on Claude 4 and later models.